**Q: How does the commercial-legal cold-start interview wrap up?**

It ends with a summary and proposed next steps. The cold-start-interview skill in Anthropic's claude-for-legal repository gives Claude this line for inviting corrections: "Here's what I heard — `~/.claude/plugins/config/claude-for-legal/commercial-legal/CLAUDE.md` is written. What did I get wrong?" That file is the team practice profile. Next comes an offer of a test contract review: "Want to throw a contract at me?" The last offer is conditional: if a CLM is connected, the skill tells Claude to offer to bulk-load the renewal register.